At a manufacturing company, all outbound traffic passes through a proxy that demands a login, and Gustavo's Java application cannot get through it to reach Claude. Once connected, he plans to split a supplier-review job among several cooperating agents and to replace his polling loop with notifications.

Version 2.30.0 of the Anthropic Java SDK, released on 2026-05-06, touches each part of that plan. On the client side, it added support for proxy authentication, which addresses the network obstacle. On the API side, it added support for Managed Agents multiagents and outcomes, webhooks, and vault validation.

Gustavo should upgrade to at least 2.30.0. If he later wants webhook events about agents and deployments specifically, those were added in version 2.47.0 (2026-06-30), so that newer release would be required.